**If I email Anthropic Support, can they give me a coupon for Claude Pro?**

*Money's tight this month, and other services have knocked a few dollars off when I asked nicely.*

Asking won't work here: Anthropic's Support team cannot issue one-off discounts or coupons. There is also no standard discounted pricing for the individual Claude plans, which are Pro, Max, and Ultra.

What you can do is use Claude at no cost. Anyone in a supported location can access the free version of Claude by going to claude.ai and signing up with an email address. The Free plan offers less usage per session than Pro does.